**Entra v2.0 access tokens: what changes for a Claude connector's API**

v2.0 access tokens are what a Microsoft Entra API app registration issues once `requestedAccessTokenVersion` is set to `2`, a step sometimes needed to register the URL of an MCP server used as a Claude connector. Among the claim differences, `iss` (issuer) changes and ends in `/v2.0`, `aud` (audience) is the API app's Application (client) ID, and `upn` is absent by default. As long as the MCP server URL stays registered, returning to v1.0 tokens requires a tenant administrator's exemption from Microsoft's identifier URI restrictions.